Ingrid, an Owner of a shipping insurer's Claude Enterprise organization, keeps a spreadsheet of six approved Claude Desktop add-ons, two of them built in-house. Nothing enforces the spreadsheet.

The allowlist for desktop extensions (local MCP servers that members install in Claude Desktop) makes her list binding at install time on Team and Enterprise plans. She builds the list first and then turns it on:

1. In **Organization settings > Connectors**, find **Allowed extensions**. It's under **Desktop extension allowlist** or, on some Enterprise plans, **Claude Desktop**.
2. Select **Add desktop extensions**, select an extension, and then select **Add to your team**. Repeat for each extension, including the two uploaded ones.
3. Turn on the **Limit the desktop extensions that your team can install on their desktop.** toggle.

Claude shows **Allowlist enabled.** Turning extensions off on a computer still takes a device key.